The dates in a question about Claude usage or spend decide which endpoint can answer it. Two tests apply: is the period on or after 2026-01-01, and is it inside the last 456 days? If both hold, the beta Usage and Cost Analytics API covers it through `/v1/organizations/analytics/usage` and `/v1/organizations/analytics/cost`. A period that fails either test, such as June 2025, has to come from a report without an earliest date. In a Claude Console organization those are the Admin API's legacy `GET /v1/organizations/usage_report/messages` and `GET /v1/organizations/cost_report`.